Yusuf runs operations for a cosmetics brand whose numbers live in Snowflake, whose payments go through Stripe and whose staff talk in Slack. He opens Anthropic's commerce-agents repository expecting ready-made hookups for all three.

None ship. The repository includes no MCP connectors, because both the shopping agent and the merchant agent reach a business's systems through the backend interfaces, `StorefrontBackend` and `MerchantBackend`.

Where an official connector is the source of record, that connector is the integration target. The README names three groups. Analytics warehouses are Snowflake, BigQuery, Databricks and Amplitude. Finance covers Stripe, Square, PayPal and QuickBooks. Delivery covers Slack, Google Drive and Gmail. All three of Yusuf's tools are on those lists, so their official connectors are what his team would integrate with if those are the source of record.